**Q: Zoom's live streaming and local recording webinar token scopes come in plain and admin versions. Presumably the local archiving one does too?**

A: Not in the classic OAuth scopes reference of the partner-built Zoom plugin in Anthropic's knowledge-work-plugins repository. That reference lists local archiving only in the admin form:

```
webinar_token:read:admin:local_archiving
```

Its description is "View local archiving webinar token information", and its one associated API is Get a webinar's archive token for local archiving. You're right about the other two: live streaming has both `webinar_token:read:live_streaming` and `webinar_token:read:admin:live_streaming`, and local recording has both `webinar_token:read:local_recording` and `webinar_token:read:admin:local_recording`.